**Two teams here run the Claude Enterprise MCP tunnel in different ways, one on Kubernetes and one on Docker Compose. When we tweak a setting, which file is each of us supposed to edit?**

That depends on how each install is deployed:

- **Helm:** edit `values.yaml`, then upgrade.
- **`kubectl apply`:** edit `values.yaml` as well, then render the chart and deploy the output.
- **Argo CD:** edit the values in the Application, then start a manual sync.
- **Docker Compose:** edit the files in the `config/` directory, then create the proxy and tunnel client containers again.

So the Kubernetes team deploys edited values, and the Compose team deploys edited config files. Either way, the edit rolls out to a tunnel stack that is already running, and the procedures aim to interrupt as few calls as possible.